**Letting Claude in Excel reach an internal tool**

A backend developer has built a remote MCP server, a service that speaks the Model Context Protocol, for warehouse stock data. Her company runs Claude for Excel through Amazon Bedrock, and planners want that data inside their workbooks. She assumes that the calls will arrive from an Anthropic server.

They won't. When the Claude Office add-ins (Excel, PowerPoint, Word, Outlook) run on a third-party platform such as Bedrock, Vertex AI, Microsoft Foundry or an LLM gateway, connectors are the remote MCP servers listed in the `mcp_servers` configuration key or in the Enterprise Admin Console. The add-in calls each server directly from the user's machine, and no Anthropic service sits in between.

She has two tasks: get the server listed in one of those two places, and make it accept requests that come from a browser.